Because each eval framework has its own structure, Anthropic's eval-audit-and-sweep workshop skill includes no script to run. It supplies guidance plus example fragments and leaves the implementation to Claude, which is expected to study the user's eval code, follow the principles in the reference files, and write the connecting glue code for that particular codebase. The fragments are illustrations of a pattern rather than drop-in scripts, so Claude reshapes them for the framework at hand. The skill names this instruction "Adapt, do not transplant."